The writable keys of `ant profile set`, the Claude Platform `ant` CLI command that edits a stored sign-in profile, form this list:

- `workspace_id`
- `base_url`
- `organization_id`
- `scope`
- `client_id`
- `console_url`

The first of them carries a caveat. A new `workspace_id` value is recorded in the profile config, but credentials issued earlier keep their old workspace until `ant auth login` is run again under the same profile.